`verify` is the component of the Middesk plugin for Claude that runs a Middesk verification end to end. It first works out which checks the decision calls for. It then creates the business or finds it, places the orders in the right sequence, and reports the result. The plugin reaches Middesk through the company's hosted MCP server.